Real trade execution is always deferred to a gated later version, so a brokerage connector starts as mock or paper only. A mocked order must carry four fields:

```jsonc
"required":["ticker","side","quantity","order_type"]
```

Here `side` is buy or sell and `order_type` is market or limit. An order may also include `limit_price` and `time_in_force`, whose values are day (the default) and gtc. This template is `broker.place_order`, from launch-your-agent, Anthropic's Claude Code skill for building on Claude Managed Agents.